**What beta header value should I hardcode for Managed Agents in my .NET client?** I've always assumed that a beta feature means looking up a header string and attaching it to every request.

You don't need to hardcode one. In the C# SDK, Claude Managed Agents is reached through `client.Beta`, and the methods there add their beta header themselves. A call such as this needs no header code from you:

```csharp
using Anthropic.Models.Beta.Sessions;

var session = await client.Beta.Sessions.Create(new()
{
    Agent = agent.ID,
    EnvironmentID = environment.ID,
});
```

The same holds for the other Managed Agents resources under that property, including `client.Beta.Agents`, `client.Beta.Environments` and `client.Beta.Vaults`. For method or type names that you haven't seen yet, look them up in the SDK repository instead of guessing.